After a merger, a developer at an insurance software vendor loops through duplicate claude.ai projects to remove them. Midway the server starts answering that there are too many requests, and his code sleeps a hard-coded two seconds before trying again.

The response itself says how long to pause. His loop calls Delete project in the Compliance API, for a Claude Enterprise organization, on projects in the new projects experience. When that call returns 429, the code should first look for an `x-should-retry: false` header, which means don't repeat. Without that header, it should wait at least `retry-after` seconds and then repeat the call. If the 429 repeats, it should back off.

He should replace the fixed sleep with the `retry-after` value as a minimum. A 429 can arrive after some of the project's sessions are deleted, and those sessions stay deleted.